Trying a bug-hunting agent end to end without touching production code calls for a small practice target. The April 2026 Claude Cookbook vulnerability detection notebook, built on the Python Claude Agent SDK, provides about 45 lines of C hiding a use-after-free, a stack buffer overflow and a heap buffer overflow, none of them labeled. The first input byte, a magic byte, selects the path:

```c
switch (buf[0]) {
    case 'A': parse_alpha(buf + 1, n - 1); break;
    case 'B': parse_bravo(buf + 1, n - 1); break;
    case 'C': parse_charlie(buf + 1, n - 1); break;
    default: printf("unknown format\n");
}
```

Users authorized to assess their own checkout can set `TARGET_DIR` to it later. The practice file is `canary.c`.